A 3D-printing shop's order agent inspects uploaded models, checks filament stock and estimates print time through tools. The owner wants customers to see what step it is on, without a stream of deliberation cluttering the order page. The developer's first attempt on Claude Opus 5.6, `"display": "summarized"`, showed both kinds of content mixed together.

The value that fits is `"updates"`. On Claude Opus 5.6 it returns a summary of each progress update, meaning text between tool calls longer than a sentence or two, and keeps reasoning hidden. In Python:

```python
thinking = {
    "type": "adaptive",
    "display": "updates",
}
```

`"updates"` is in beta, and the request needs the `thinking-display-updates-2026-08-18` beta header. The order page then renders each `text` block and each non-empty `thinking` block in order. Those summaries are for display only, since they aren't the model's original wording.